Pottery was dropped from next term's schedule, yet a school's timetabling agent still has a saved note reserving the art room for it. The developer had been blanking outdated notes by writing "ignore this" into them and would rather take them out altogether.

Memory stores, the beta feature that gives Claude Managed Agents persistent memory across sessions, have a delete call for individual memories. In the Python SDK, pass the memory's ID and the ID of the store that holds it:

```python
client.beta.memory_stores.memories.delete(
    mem.id,
    memory_store_id=store.id,
)
```

Deleting removes the memory but doesn't delete its memory versions, the immutable records created by each change to a memory. The pottery note's earlier text therefore stays in the store's history for as long as those versions are retained. Each version is kept for 30 days after it's written and might be deleted after that.